**`mid-conversation-tool-changes-2026-07-01`: references only**

`mid-conversation-tool-changes-2026-07-01` is the beta header that enables mid-conversation tool changes for Claude strictly by reference, meaning a `tool_addition` or `tool_removal` block names its tool with a `tool_reference`. Bedrock Mantle and Vertex offer no other header for the feature. On those two platforms, any tool that may be added later has to be declared in `tools[]` in advance, with `"defer_loading": True` if it starts hidden. The feature does not work with Claude Sonnet 5.